**Our executor has to be a non-Claude model. Can a strong Claude model still help without wrecking the budget?**

It can, and this is one of the documented exceptions to the usual advice against multi-model designs in a Claude cost search. When the executor, the model that carries out the task, is constrained to be cheap or non-Claude, one up-front plan call by the strong model can pay off. The shape matters: the strong model writes a plan once at the start, and there is zero mid-run interaction afterward. Treat this as grounds for a task-shape preflight, a check before investing in the design, and measure the result on your own eval before adopting it.